While building an interactive map for a Model Context Protocol (MCP) server, Hassan concludes that the underlying transport needs a new behavior. He drafts a message to the MCP Apps Working Group, assuming the people who maintain MCP Apps, the official extension for interactive user interfaces, can make the change.

They can't decide it, because core protocol ownership is outside that group's scope. Any change to base MCP semantics, to transports or to the base lifecycle is proposed through the SEP process, MCP's route for proposals, and is owned by the relevant group or by the Core Maintainers. Hassan should write his transport idea up as a SEP. The parts of his work that concern the extension itself, such as how his app is declared or how it exchanges messages with the host, remain topics for the MCP Apps Working Group.